**I've drafted a dozen rules for my personal AI values. Is there a target number in the Claude Academy course for teachers, and is anything else required?**

Aim for two or three. The personal AI value document in Claude Academy's AI Fluency for K-12 Educators course should capture the 2–3 rules you want to hold yourself to. It should also name the one kind of work you will always do yourself. Lesson 8, "AI's constitution, pedagogy, and you," has you check that both are present when you ask AI to draft the document from your context document. The draft is meant to be short and clean, organized under Intentions, Principles, and Boundaries.